The org-planning skill, from the human-resources plugin in anthropics/knowledge-work-plugins, divides its work into four planning dimensions. Headcount asks how many people are needed, in what roles and by when. Structure covers reporting lines, span of control (the number of direct reports a manager has) and team boundaries. Sequencing asks which hires are most critical and what the right order is. Budget covers headcount cost modeling and trade-offs.